Sergio keeps deployment keys in GitHub Actions secrets. He has locked down the default branch and the release branches, and considers that enough to let Claude fix failing pull requests from a dependency bot.

One more check is due before he lists the bot for PR Steward, the Claude service that pushes commits to pull requests and attempts to fix failing checks. He needs to see whether his installation of the Claude GitHub App grants write on workflows, which lets PR Steward push changes to workflow files.

With that permission, a PR Steward session can push a workflow file to a new branch, and GitHub Actions can run it there with his Actions secrets. The branch rules on his default branch and release branches don't apply to that new branch. Sergio reviews the permission first and edits `.claude/skills/steward/SKILL.md` to list the bot afterward.